An operations engineer, Aiko, notices that her monitoring job reports fewer Claude caps than she expected. The job asks for only two entries per request and never goes back for more.

Her job calls List Organization Rate Limits, `GET /v1/organizations/rate_limits` in the Claude API's beta organization API, and its `limit` parameter has truncated the result. When that happens, the response's `next_page` field holds a cursor. She sends that value back as the `page` query parameter to get the remaining entries:

```bash
curl -G https://api.anthropic.com/v1/organizations/rate_limits \
    --data-urlencode "limit=2" \
    --data-urlencode "page=$NEXT_PAGE" \
    -H 'anthropic-version: 2026-10-21' \
    -H "Authorization: Bearer $ANTHROPIC_API_KEY"
```

The cursor is opaque, so Aiko passes it along as received and does not parse or construct it. Her loop stops once `next_page` is `null`, which means that no entries remain beyond that response.